**Cross-session messaging beyond the current machine**

Claude Code's cross-session messaging, which carries text from Claude in one session to Claude in another, has two remote routes, and both pass through Anthropic servers. A message addressed to a session on another of your machines arrives over that machine's Remote Control connection. A message addressed to a cloud session goes from Anthropic servers straight to that session. For Claude to start a conversation with a session on another of your machines, you need Claude Code v2.1.225 or later.